**What the notification dot on the Settings menu means in Claude for Government**

A notification dot on the **Settings** menu of the Claude for Government organization admin portal signals that a required step has not been finished. For an organization owner, it is the prompt to revisit the checklist that is usually completed a single time during initial setup. That checklist is the Readiness page, found at **Settings > Readiness**, and it shows which step is outstanding.